Because models in scvi-tools need raw integer counts, those counts have to be preserved before any normalization takes place. One line saves a copy of the matrix to a layer:

```python
adata.layers["counts"] = adata.X.copy()
```

A second line registers that layer for the scVI model:

```python
scvi.model.SCVI.setup_anndata(adata, layer="counts")
```

This pattern is the first critical requirement, "Raw counts required", in the scvi-tools skill of Anthropic's bio-research plugin.